**ROUGE for recall, BLEU for precision**

ROUGE scores measure the overlap between a Claude-generated summary and a reference summary created by an expert. Their focus is primarily recall, which suits them to evaluating content coverage. BLEU scores came from machine translation and can be adapted for summarization. They measure the precision of n-gram matches, meaning matching runs of consecutive words, between generated and reference summaries. A higher BLEU score indicates phrases and terminology similar to those in the reference.